**MDM profiles alongside the Enterprise Admin Console**

A mobile device management (MDM) profile is optional when Claude Desktop on third-party (3P) is deployed through the Enterprise Admin Console, where the app downloads its settings from the organization's settings on claude.ai. Optional doesn't mean inactive, though. If a profile is present on the device, it can still decide some settings, or it can keep that device off the console. An administrator moving to the console should account for profiles already installed on devices.